On Claude Code versions earlier than v2.1.305, a sign-in ended as soon as the local port for the browser's result couldn't be opened, and no sign-in URL was offered as a fallback. Two fixes apply on those versions: updating Claude Code and signing in again, or skipping the browser by authenticating with a token or API key. The failure showed up as a message such as this one:

```text
Failed to start OAuth callback server: Failed to start server. Is port 0 in use?
```